Yuki, a staff engineer, tallied the lines that Claude Code helped write in her team's merged pull requests. Her hand count is higher than the dashboard's total, and she notices that her files are full of lines that hold only a closing brace.

The figure she is comparing against is "LOC with Claude Code", where LOC means lines of code. It appears at claude.ai/analytics/claude-code on Claude for Teams and Claude for Enterprise plans and comes from contribution metrics, a public beta feature that needs a connected GitHub organization. It totals the lines of code across all merged PRs that were written with Claude Code assistance. Only "effective lines" count, defined as lines with more than 3 characters after normalization. A line containing just `}` falls below that threshold, so it adds nothing to the total.